**Q: A colleague insists that once Claude has produced its thinking, sending it back alongside tool results is free. I'm reviewing our Claude API costs. Is she right?**

She isn't. During a tool loop, the thinking from earlier requests of the current assistant turn stays in the context, and later requests of that turn are charged for it as input tokens. This holds on every model.

Take a two-request turn. Claude thinks and calls `get_weather`, then you send back the result. The second request carries the first request's thinking block and bills it as input.

Stripping the blocks to save money backfires: dropping all of them makes Claude lose that reasoning, and dropping only some blocks of a run returns a 400 error. With prompt caching, thinking blocks are cached with the tool results that follow them.